**How to keep API documentation in sync with Claude Code Action**

This procedure sets up Claude Code Action, Anthropic's GitHub action for Claude Code, to update a README whenever a pull request changes API files. A matching example lives in the action's repository at `examples/pr-review-filtered-paths.yml`.

1. Trigger the workflow on `pull_request` and add a `paths:` filter that matches the API source files, such as `"src/api/**/*.ts"`.
2. Add a step that begins with `- uses: anthropics/claude-code-action@v1`.
3. In the step's `with:` block, write the task instructions under `prompt:`. A multi-line `|` block suits longer instructions.
4. Supply the API key in the same block as `anthropic_api_key: ${{ secrets.ANTHROPIC_API_KEY }}`.

The trigger and step together look like this:

```yaml
on:
  pull_request:
    paths:
      - "src/api/**/*.ts"

steps:
  - uses: anthropics/claude-code-action@v1
    with:
      prompt: |
        Update the API documentation in README.md to reflect
        the changes made to the API endpoints in this PR.
      anthropic_api_key: ${{ secrets.ANTHROPIC_API_KEY }}
```

No mode setting appears in the file, because the action detects its mode from the configuration. Since a `prompt` is present, it runs in agent mode (also called automation mode) and executes immediately, without anyone typing an @claude mention. Were the `prompt` removed, the action would run in interactive mode and respond to @claude mentions instead.

According to the action's documentation, once matching API files are modified, Claude updates the README with the latest endpoint documentation and pushes the changes back to the PR.

One limit applies to outside contributions: the action skips pull requests from forks unless its `allow_fork_prs` input is `true`.